**The Claude reviewer in openshell-policy**

The Claude reviewer, enabled with `review.mode: claude` in the openshell-policy reference (anthropics/claude-quickstarts), judges an agent's requests for more network access. It is optional and runs only after the deterministic gates. Its input marks the requesting agent's rationale as untrusted. When it narrows a request, it does so by rejecting with a reason that says what to ask for. The reviewer cannot approve anything outside the ceiling, the signed file stating the most access a kind of agent may hold. It also cannot approve past NVIDIA OpenShell's risk findings unless an operator allows that.